`disableDesktopLocalSessions`, `sshConfigs`, and `sshHostAllowlist` can be combined in Claude Code's `managed-settings.json` on each user's computer. The first turns off Claude Desktop's local sessions and requires Desktop v1.37937.0 or later. The second gives users a saved SSH connection, and the third limits SSH sessions, which run Claude Code on a remote machine, to the listed host. This setup is for users who sign in to Desktop with a Claude account.

```json
{
  "disableDesktopLocalSessions": true,
  "sshConfigs": [
    {
      "id": "shared-dev-vm",
      "name": "Shared Dev VM",
      "sshHost": "dev.example.com"
    }
  ],
  "sshHostAllowlist": ["dev.example.com"]
}
```